A weekly digest for a film production company lists files that staff uploaded to Claude. Its "Name" column is blank, even for uploads from months earlier, and the developer is hunting for a parsing bug. The parser is fine.

In the Compliance API Activity Feed (`GET /v1/compliance/activities`), activities about a file, project document or artifact do not include its name or title. As of September 24, 2026, the `filename` and `title` fields on these activities are always `null`, an empty string or omitted. This also applies to activities recorded before that date, so fetching older events again will not restore the names.

The digest's code should tolerate all three forms. To show a name, it must take the ID on the activity, such as `claude_file_id`, and look it up separately through the matching Compliance API metadata endpoint.